**What does Bedrock do with an MCP `configs` entry whose name matches nothing on the gateway: reject it, strip it or keep it?**

It keeps the entry, and the entry has no effect. In Claude Managed Agents on Amazon Bedrock (beta), `configs` (C#, Go: `Configs`) holds an MCP toolset's per-tool entries. When the name in an entry matches no tool, the request raises no error, and the entry is still visible when you read the agent back.

The tool you had in mind then follows the toolset's `default_config` (Java, PHP: `defaultConfig`; C#, Go: `DefaultConfig`). For instance, an entry written as `search_tickets` does nothing for a gateway tool named `tickets___search_tickets`. A successful response and a clean read-back therefore don't confirm the name. Comparing it with the AgentCore Gateway's tool list does.